# Five mistaken beliefs about Compliance API sessions

The Compliance API gives Claude Enterprise organizations two families of session endpoints: local (`/v1/compliance/apps/sessions/local`) and remote (`/v1/compliance/apps/sessions/remote`). Responses identify each session's product with a `product_surface` value.

**"An Admin API key opens everything."** Keys of the form `sk-ant-admin01-...` work with neither family. The response is 403 Forbidden.

**"I can edit or remove a session through these endpoints."** Both the local family and the remote family are read-only.

**"Claude Code cloud sessions are in the remote list."** The session endpoints do not return Claude Code cloud sessions or Claude Code cloud scheduled tasks. Running in the cloud does not make them remote sessions; only belonging to a project in the new projects experience does. Remote results come solely from Cowork, Claude Tag, Claude Duet, and the new projects experience. Coverage of Claude Tag and the new projects experience is in beta.

**"Claude in Chrome conversations live in one place."** Such a conversation can take any of three forms: a local session, a remote session, or a chat. Claude in Chrome session coverage is in beta.

**"`office_agents` means Microsoft."** The prefix is shared by two sets of add-ins, both returned by the local endpoints. Claude for Microsoft 365, in desktop or web apps, uses `office_agents/excel`, `office_agents/powerpoint`, `office_agents/word`, and `office_agents/outlook`. The Google add-ins, whose coverage is in beta, use `office_agents/google_docs`, `office_agents/google_sheets`, and `office_agents/google_slides`. When the value is `office_agents` alone, the app is unspecified and either set may have produced the session.